A cinema chain's showtime assistant appears on a PHP website, a Java booking backend, C# lobby terminals and a Rust gateway. The lead developer wants every one to send an explicit empty speed for the model that takes over declined questions.

On the Claude API this is a `null` `speed` on a fallback entry, the item naming a model that retries a refused request. The SDK forms are:

- **PHP:** `BetaFallbackParam::with(model: $model)->withSpeed(null)`
- **Java:** `.speed(Optional.empty())`
- **C#:** `new BetaFallbackParam(model) { Speed = null }`
- **Rust:** `Nullable::Null`

With client-side fallback, `null` is the value to use for a standard-speed retry. With server-side fallback, the beta matters: `server-side-fallback-2026-07-01` runs the attempt at standard speed, while `server-side-fallback-2026-06-01` treats `null` as if `speed` were not set.